**Q: I'm fairly new to PR Steward. It wrote `PR Steward is paused on this pull request`, with nothing about a monthly spend limit. What does paused mean here, and how does it come back?**

For Claude Code's PR Steward, this general pause comment has two possible causes: usage credits ran out while it was working on the GitHub pull request, or billing setup is unfinished. The rest of the comment says which one applies. Ask an Owner of your Claude organization to add usage credits or raise the spend limit, or to finish billing setup as the comment describes. Once that's done, PR Steward picks up again at the next push or comment on the pull request.